**Changing the model behind Claude Code's automatic security reviews**

A Claude Opus model is the default reviewer for both model-backed checks in the security-guidance plugin for Claude Code. Each check has its own setting, so one can be changed while the other keeps the default. To run the review that follows each turn on a different model, set `SECURITY_REVIEW_MODEL`. For the review that runs when Claude commits, the one to set is `SG_AGENTIC_MODEL`.